**Our CI job ran `claude -p`, exited 0, but the answer has nothing from the background subagent it launched. How do I tell what happened?**

Look in stderr for a line beginning with `Background tasks still running`. If it's there, Claude Code hit its 10-minute cap on waiting for background work and stopped the work named in that line. Exit code 0 doesn't rule this out.

To have the run wait longer, raise the `CLAUDE_CODE_PRINT_BG_WAIT_CEILING_MS` environment variable, which is in milliseconds. For 30 minutes:

```bash
CLAUDE_CODE_PRINT_BG_WAIT_CEILING_MS=1800000 claude -p "<prompt>"
```